The documents server of the Contract Reasoning skill, in Anthropic's Claude for Healthcare plugin, can find the liteparse extractor in three places: at `$LITEPARSE_PATH`, in the server's own `node_modules`, or as `lit` on the PATH. It reports which one it is using in `extractor`. The server's `.npmrc` pins the public npm registry, so installing liteparse behaves identically whether or not the user's global npm config points to another registry.